The token bill for a wildlife survey app jumps whenever a ranger asks which trails had foxes last month. Claude queries one camera trap after another, and each query returns hundreds of sighting rows, of which only a handful matter.

Programmatic tool calling (PTC) on the Claude API is meant for both halves of this problem: a task that needs many tool calls in sequence, and tools whose large intermediate results should be filtered before they reach the context window. Claude writes code that calls the sighting tool as a function, and that code runs in the code execution container. It discards the deer and badger rows and returns a short list of trails. Token cost scales with that final output, so the raw rows from each camera do not drive the cost.